# Worked example: an auditor checks a sample with axt-verify events

A parent organization hands an auditor an Activity Feed export spanning two child organizations. The auditor wants to confirm that its Access Transparency events are committed in the transparency log, the beta, append-only signed record Anthropic maintains. The check is voluntary, since the log exists whether or not anyone verifies it. The auditor needs an API key with the Activity Feed scope and follows the same steps the organization would.

**First attempt.** The auditor runs `axt-verify`, Anthropic's verifier, on the whole file with one child's UUID. It exits `1`, because every event whose `organization_uuid` differs from `--org` fails.

**Second attempt.** The export is split by organization, and each part is checked with its own UUID:

```bash
export ANTHROPIC_COMPLIANCE_ACCESS_KEY="<your Compliance Access Key>"
axt-verify --org 25f6429a-3293-49bf-afed-cb312911554b events child-a-export
```

Rows of other activity types need no filtering, as `events FILE` skips them without failing them.

**Failures that could remain.** Status `1` still results if a leaf, the event's log entry, cannot be rebuilt. Examples are a non-string value in a documented field, a duplicated field name, or a `type` that is missing or an unrecognized Access Transparency variant. It also results if an inclusion proof comes back for the wrong `leaf_index`, is refused with `400`, `401` or `403` for an event the feed served, or never arrives within the wait although the latest checkpoint covered the index from the start.

**What a verified outcome shows.** The copies in the file are committed under the log's current checkpoint, and the check can be repeated at any later date. It says nothing about what the feed serves today, because the feed is not re-read. For that, the organization compares a fresh export of the range against the kept file.